**Q: Total beginner here! I followed along in the agent-sdk-workshop, typed the Freeform command, and got a warning about my system prompt being empty. Did I mess up an install step?**

No, the warning is normal. In Anthropic's agent-sdk-workshop, the Freeform breakout starts with nothing configured, so this command, run from the repo root before you have edited anything, produces that message:

```bash
./workshop breakout freeform
```

The system prompt is the set of instructions you write for your agent, and Freeform's `config.py` leaves it blank on purpose. Treat the warning as your cue to open `config.py` and fill it in. A good first edit is to uncomment one tool category and write a three-sentence prompt, then run the same command again.